Two car-wash chains merged, and the developer folding the second chain's service logins into the first chain's setup saw the import stop partway. Every later request returned `400` with `credential_limit_exceeded`.

The import used the Claude Tag API, a beta available only to Claude Enterprise organizations, to add credentials to a Bundle. A Bundle accepts new credentials until it holds 100. That count covers the credentials that people added as well as those added by code.

To see what fills the Bundle, the developer sends `GET /credentials` under `https://api.anthropic.com/v1/organizations/claude_tag/bundles/{bundle_id}` and reads the whole paginated list. Obsolete entries come out with `DELETE /credentials/{credential_id}`, except read-only ones, which a person deletes in claude.ai. The `last_used_at` timestamp helps spot stale logins, though it can lag behind the latest use.